# Cleanup ticket review: storage used by self-hosted Claude Managed Agents upgrades

A storage cleanup ticket proposes four deletions around the upgrade of two self-hosted Claude Managed Agents deployments to 0.20.0, one on Kubernetes and one on Docker Compose. Each proposal is declined below, with the reason.

**Proposal 1: delete the old release's archive, images and settings (both deployments).**
Keep all three, because they're needed for a rollback. The upgrade includes a database schema migration that can't be reversed, so a rollback might also require restoring the database backup. Anything written after that backup is lost in a restore.

**Proposal 2: prune the previous sandbox image from the registry (Kubernetes).**
Leave it in place. Rollback isn't the only reason: some existing sessions keep using the old sandbox image after the new images are pushed.

**Proposal 3: extract the new archive to a scratch directory and purge it afterward (Docker Compose).**
The new stack runs from the directory where the archive was placed, so that directory has to be permanent. Whoever does the extraction should also check the umask, and run `umask 022` first if it's stricter than `022`. The new stack doesn't start otherwise.

**Proposal 4: strip the unfamiliar database and volume names from `.env` (Docker Compose).**
Those entries come from `compose/keep-names.sh`, a script in the new archive. It records the existing database and volume names in `.env`, and that file is then copied with `compose.config.yaml` to the new Compose directory. The upgraded stack relies on the recorded names to find its data.